Semgrep picks the best LLM for each security task by running its own evaluations, Anthropic's case study reports. Staff Engineer Bence Nagy said, "We benchmark models against real-world data, constantly monitor performance across over 1000+ customers and let the results guide us." Product Marketing Manager Chushi Li said Semgrep treats model benchmarking and selection as its own responsibility and not the customer's. Li added that anyone can request a specific model, but customers generally trust Semgrep to choose per task.